**Does each developer on my team have to set up Claude linked billing separately? And who's allowed to approve it?**

No, the link is made once for the whole organization. In linked billing on the Claude Platform, a beta feature that lets customers pay for Claude API usage on a third-party platform without sharing an API key, a Console user with an Owner, Admin or Billing role approves the link. Because the link belongs to the organization, it works the same way for an individual developer as for a large team. Approval is per platform: customers approve each linked platform, so a second third-party platform needs its own approval.